# Administrative controls in a Claude for Teachers district organization

Claude for Teachers is free for verified US K-12 educators through July 30, 2028. Teachers can sign up individually, or a school or district can set up one organization for its staff. That organization is a free Claude Enterprise organization, so it has the standard Enterprise admin controls, and every one of them is found in **Organization settings**. The offering is for educators and does not include student accounts.

Several of the controls determine who belongs to the organization and what each person can do there.

**Members and roles.** Administrators manage the membership and assign roles. A teacher's role governs which features, which models, and which connectors that teacher can use.

**Sign-in and provisioning.** SSO (single sign-on) means that staff sign in through the district's identity provider. An administrator can make district SSO mandatory and can provision members through SCIM, one of the two forms of automatic account creation, the other being just-in-time provisioning. Email invitations are disabled once automatic account creation is on.

**Domains.** An administrator can verify the district's email domains and block personal Claude accounts on them. Verifying a domain involves adding it, publishing the DNS TXT record shown on the page, and clicking Verify. The setting named Restrict organization creation stops district email addresses from creating personal Claude accounts.

Each control answers a separate question. SSO sets how teachers sign in, SCIM handles how their accounts get created, domain restrictions deal with personal accounts on district addresses, and roles set what a member can use after joining.